The owner of a small design studio reads that AI is speeding up how fast software flaws are found and exploited. Most of the advice she finds assumes a dedicated security staff, and she has none.

Anthropic's article "Preparing your security program for AI-accelerated offense" speaks to small organizations, solo developers and open-source maintainers without a security team. The same risks apply to them, Anthropic says, but the actions are simpler:

- Turn on automatic updates for the operating system, browser and every application that offers them.
- Prefer managed services over self-hosting.
- Use passkeys or hardware security keys on every account that supports them.
- Enable the free security tooling on the code host.

Anthropic calls automatic updates the single most effective action available, which gives her a place to begin.